# Glossary: Five Terms for Tool Approval in Claude Managed Agents on Amazon Bedrock

Claude Managed Agents is in beta on Amazon Bedrock, where agents get their MCP tools from Amazon Bedrock AgentCore Gateway. These terms come up whenever you decide which tool calls need a person's approval.

**Target.** Anything that you place behind the gateway. An AWS Lambda function can be a target, and so can an MCP server that you run yourself.

**Gateway tool name.** The name that the gateway gives a target's tool, in the pattern `<target>___<tool>`. The separator is three underscores. With a target named `tickets` and a tool named `search_tickets`, the result is `tickets___search_tickets`.

**Toolset policy.** The permission policy in a toolset's `default_config.permission_policy` (Java and PHP: `defaultConfig.permissionPolicy`; C# and Go: `DefaultConfig.PermissionPolicy`).

**Entry.** An item for one tool in the toolset's `configs` (C# and Go: `Configs`). An entry's policy overrides the toolset policy. What gets saved depends on what you send. An entry sent without a policy is stored with the toolset policy from that same request. An entry that you read from the agent and send back holds on to its policy, even when that request changes the toolset policy.

**`always_ask`.** The policy under which each call waits for approval, written as:

```json
{"type": "always_ask"}
```

Because entries outrank the toolset, requiring approval for all of a toolset's calls takes this value in two places: the toolset policy, and every entry that names some other policy.